No new security risks were attributed to giving Model Context Protocol (MCP) tool names a standard format. A reviewer asking whether case-sensitive names of 1–64 characters from a fixed character set add security exposure will find the answer "None" under security implications in SEP-986, created on 2025-07-16. That assessment belongs to the design as accepted, and protocol changes after finalization are documented in the current MCP specification and its changelog.